**The 15-second mark for MCP servers in the Claude Office add-in**

An MCP server that needs longer than 15 seconds to reply can fail as a connector in Claude for M365 when the add-in runs through Amazon Bedrock, Google Cloud Vertex AI, Microsoft Foundry, or an LLM gateway. The user sees this in the Connectors list as the error "timed out". That wording can also come from other cases where the browser returned nothing, such as a host missing from the network allowlist, so server speed is one cause to rule out among several.